**Q: What does Ramp's Austin Ray mean by a "velocity bet"?**

Austin Ray, a Staff Software Engineer at Ramp, used the phrase in an Office Hours conversation with Boris Cherny, the creator of Claude Code, to describe Ramp's habit of building for future AI models. The bet, as he put it, is that the things a team would put in place to make agents work really well right now are "going to become technical debt really quickly," and that this debt will slow the team down. In Ray's view, a team that aims a little further into the future, or sometimes a lot further, ends up getting further with the resources it has.